**Carrying code validity forward to the medical necessity step**

Step 5 of a review, the Medical Necessity Assessment, applies the rubric.md decision rules, and those include a check on whether the submitted codes are valid. For that check to work, an earlier failure has to be kept on record. Accordingly, the anthropics/healthcare Prior Authorization Review skill instructs Claude, in its Intake & Assessment subskill, to save the failure status of any invalid ICD-10 (diagnosis) or CPT/HCPCS (procedure) code.